Ranking private-equity and financial buyers in a sell-side process means recording how large each fund is, which sectors it targets, how its portfolio overlaps and what it has done lately. Those points sit in the columns Fund Size, Sector Focus, Portfolio Overlap and Recent Activity, between a Sponsor column and a Priority column rated A/B/C. The six-column table is how the buyer-list skill of the Investment Banking plugin, from Anthropic's anthropics/financial-services repository, assesses each financial sponsor.